How hard should the agent try? A developer at a marina berth-reservation service picked the cheapest setting for Claude Opus 5.5 on day one and now wonders which step up is worth paying for.

That setting is effort, the per-request level on Claude Platform that trades cost for intelligence. Anthropic ran Claude Opus 5.5 alone on its internal agentic-coding benchmark of 370 repository tasks on September 19 to 20, 2026:

| Effort | Attempts solved | Cost per attempt | Attempts per task |
| --- | --- | --- | --- |
| `low` | 74.8% | $0.35 USD | one |
| `medium` (default) | 86.6% | $0.84 USD | five |
| `high` | 88.4% | $1.38 USD | five |
| `xhigh` | 91.1% | $4.11 USD | one |

The first step bought 11.8 points for $0.49 USD. The next bought 1.8 points for $0.54 USD, and the last bought 2.7 points for $2.73 USD. Moving from `low` to `medium` is the step to test first on his own tasks.